Before rolling anything out to attorneys, a software engineer on a law firm's technology team likes to see the actual files behind a tool. He has read about the add-ons that Anthropic offers for legal work with Claude and wants to know whether they are published anywhere he can look.

They are on GitHub. The resource list in Anthropic's guide "Claude for the legal industry" includes an open-source legal plugins repository, described as the GitHub repo where Anthropic publishes the legal plugins covered in that guide. The engineer can go to the repository to find the plugins he read about. For setting them up, the guide lists a separate resource: the legal tutorials on Claude.com, whose step-by-step guides include installing the legal plugins.